# Questions admins ask before connecting GitLab to Claude Tag

**Where do I install the Claude app in GitLab?**
There is nothing to install. This is where GitLab differs from GitHub. For Claude Tag, you give Claude a GitLab user of its own and then add that user's personal access token as a connector in your Claude organization.

**Who is allowed to do the setup?**
Adding the connector requires either the **Owner** role or the **Claude Tag Admin** permission in the Claude organization. The GitLab side requires permission to create a user or, on tiers that offer it, a service account, along with permission to add that account to the groups or projects Claude should reach.

**Do we need GitLab Premium or Ultimate?**
No. On those two tiers, a service account is the cleanest option because it is plainly not a person. On any other tier, create a regular user such as `claude@yourcompany.example.com` and treat it as a bot seat, and it works the same way.

**What will teammates see when Claude comments in GitLab?**
They see the display name and avatar of Claude's GitLab account on its comments and issue activity, so set both to whatever you want shown.

**Is a GitLab plugin required?**
The connector works without one. If your organization's plugin library contains a GitLab plugin, add it in the places where GitLab applies. It tells Claude how to call the GitLab API and adds ready-made workflows.